**Worked example: from a weakness to a suggestion in skill-creator's analysis.json**

The skill-creator plugin (anthropics/claude-plugins-official) defines `analysis.json` as the output of its post-hoc analyzer, which describes a comparison between a winning skill and a losing one. The sample in its schema follows one flaw through several fields.

Start with `comparison_summary`. It names the `winner`, here "A", gives the paths of both skills in `winner_skill` and `loser_skill`, and states in `comparator_reasoning`, briefly, why the comparator picked that side.

Next come two lists of strings. In `winner_strengths`, the winning skill is credited with clear step-by-step instructions and a validation script. The matching list for the other skill reads:

```json
"loser_weaknesses": [
  "Vague instruction 'process the document appropriately' led to inconsistent behavior",
  "No script for validation, agent had to improvise"
]
```

The first of those weaknesses returns in `improvement_suggestions`, an array of objects:

```json
"improvement_suggestions": [
  {
    "priority": "high",
    "category": "instructions",
    "suggestion": "Replace 'process the document appropriately' with explicit steps",
    "expected_impact": "Would eliminate ambiguity that caused inconsistent behavior"
  }
]
```

Each object has four fields. The `priority` value ranks the change, "high" in this case, and `category` says what kind of change it is, here "instructions". The `suggestion` states the edit itself, which quotes the same vague phrase and swaps it for explicit steps. Finally, `expected_impact` says what the edit should achieve: removing the ambiguity behind the inconsistent behavior. The proposed fix gives the losing skill the same quality, explicit steps, that the sample lists as a strength of the winner.